**Reading `isError: true` after a link request in an MCP App**

When a user on the web or in Claude Desktop declines to follow a link that an MCP App asked Claude to open, the app learns of it through a result carrying `isError: true`. Had the user agreed instead, the destination would have opened in a new tab. Both paths begin at the **Open external link** modal, which Claude shows in response to the app's `ui/open-link` request for a web URL.